Common Room's listing in the Claude marketplace makes a claim about how its connector's results are grounded. It says that every result rests on "real context, real prioritization, and real revenue opportunity", drawn directly from the user's CRM (customer relationship management) fields, scores, enrichment, and signals. The stated aim, in the listing's words, is "so you always know what's actually happening in your accounts."